**Q: PR Steward is acting strangely on my GitHub pull request. Where do I even begin?**

Begin with the pull request's comments. PR Steward, the Claude Code feature that works on GitHub pull requests, posts a comment in many cases where it can't start, stops, or pauses. If you find one, match its wording to the explanation for that message. For example, `PR Steward didn't start: only someone with write access` means that a person with write access must add the `claude-pr-steward-watching` label or comment `@claude steward`.

An empty thread doesn't tell you that everything is fine. Some causes of PR Steward not starting leave nothing on the pull request. In that case, go through the possible causes one by one: your command comment, the type of pull request, PR Steward's settings, and the rules for bots.